For a declined unit, meaning a selected finding that received no patch, the `F<n>.md` note of the Claude Security plugin for Claude Code states how many attempts were made and that none passed the panel's review. When the unit's `confirmed` field is false, it says instead that the review found the finding not exploitable as the report describes at this revision. The note also gives the reason, any claim not made with confidence, the rejected attempt's diffstat (when the verifier reviewed a diff) and the original recommendation.